Being signed in to the personal account, lacking a seat in the organization (even as an Owner), or having the personal account on another email address can each keep a Claude Team or Enterprise member from finding the "Close your personal account" setting that starts a migration. Some people have a different entry point: App Store subscribers get "Move to [your organization]," and anyone shown a "Choose what happens to your personal data" banner should go through it. An admin can be asked whether the organization's settings are the remaining cause.